**Enterprise Frontier Safeguards: release status and terms**

*Is EFS generally available? Which terms cover it?*

Enterprise Frontier Safeguards (EFS) on Claude Platform is in beta. Its availability comes under the agreement that your organization has with Anthropic. Examples of such agreements are the Internal use only terms, the Commercial Terms of Service (https://www.anthropic.com/legal/commercial-terms), and the Service Specific Terms (https://www.anthropic.com/legal/service-specific-terms). Keep the beta status in mind when you set up customer-owned storage, the EFS feature that holds a workspace's Sealed Safety Data in a bucket in your own cloud account. The beta identifier that Admin API requests for that feature carry is `efs-2026-10-01`.